A sales coordinator at a job shop asks for a customer quote and expects to check it right there in the chat before it goes out. She does not want a line saying "see attached."

Claude for Manufacturing's shared reply rules are written for that expectation. They define a "document" as something a person reads, signs or sends: the quote, the cost sheet, the NCR (nonconformance report), the 8D, the RFQ (request for quote) package, an email draft, the morning report or the intake form. The plugin's skills are told to print a document in the reply, in full. Saving a copy to a file as well is fine, but a file instead of the reply is not. The stated reason is that the person reads the reply, and every delimited block and outbound check lives in it. A whole morning report follows a separate exception when its page was written.